**Six failures to trace through the test code**

Before presenting an accuracy figure, the developer of a ski-resort concierge bot on the Claude API rereads the test code. Failed requests default to 0, while a crash in the scoring step defaults to pass. "Those roughly cancel out," a colleague suggests.

Both defaults contaminate the eval's headline number, because failures unrelated to the model are silently scored among real answers. Direction does not matter. Check how the runner, the code that executes the cases, handles each of these:

1. a timeout
2. an API or rate-limit error remaining after retries
3. unparseable output
4. a response cut off at `max_tokens`
5. a tool that threw
6. a grader that itself failed

Attempts without scorable output go to an `errors.jsonl` sidecar file with a failure class. Cut-off responses stay in `results.jsonl` marked `status: truncated`.